An unfamiliar mid-month charge of $258.06 has appeared on the company card of a US podcast production house, and Felix, the bookkeeper, wants to understand it. The firm pays monthly for a Claude Team plan, and on January 15 a producer moved five colleagues to a higher seat type.

Seat upgrades on a Claude Team plan are charged immediately at a prorated amount, and Felix's case mirrors Anthropic's monthly billing example. There, the billing cycle starts January 1, and five Standard seats are upgraded to Premium seats on January 15, with 16 days remaining in the month:

($100 × 5 seats × 16 days) ÷ 31 days = $258.06

The payment method is charged $258.06 on January 15 for the January seat upgrades. Felix can record it as the cost of the five upgrades for the rest of that month. The example uses US prices, excludes taxes, and pricing is subject to change.